**Extra plugin marketplaces for one group on top of the shared list**

One group of Claude Desktop 3P users can receive its own plugin marketplaces while keeping everything on the organization-wide list, including marketplaces added there in the future. The group's list can alternatively replace the shared one. Setup happens in the group's permission policy in the Enterprise Admin Console, through **Edit** beside **Plugin marketplaces**. The additive behavior is the starting state, since a new list begins with no entries and with **Also include the organization’s marketplaces** already selected.